**The runner-and-session-to-proxy path**

The path from a runner and its session to Claude Code's self-hosted Agent Proxy carries the session's requests, and Anthropic API calls are among them. A runner is a pod, VM, or container that registers with Anthropic, takes a session, and checks out its repository. If it doesn't use Anthropic-managed git, its HTTPS clones travel on this path too. By default, so do the runner's registration and polling.